For a planetarium's lobby kiosk, a developer asks a current Claude model through the Claude API to "build a page showing the solar system." The result is accurate and neatly laid out, but the planets sit still and nothing responds to touch. He had pictured orbits in motion and a fact card on tap, and he starts hand-coding them afterward.

Neither wish was in the prompt. With current Claude models, animations and interactive elements should be requested explicitly whenever they are wanted. This belongs to the wider migration advice from earlier generations: describe exactly what should appear in the output.

A revised prompt names each feature:

```text
Build a page showing the solar system. Animate the planets along
their orbits. When a visitor taps a planet, open a card with facts about it.
```